Two SigV4-signed Claude token count requests can be told apart by path, signing name and one header. A path that begins with `/anthropic`, as in `/anthropic/v1/messages/count_tokens`, together with the host and signing name `bedrock-mantle`, identifies Amazon Bedrock. The shorter `/v1/messages/count_tokens` path, the name `aws-external-anthropic` and an extra `anthropic-workspace-id` header identify Claude Platform on AWS. The differing curl options are:

```bash
# Amazon Bedrock
--aws-sigv4 "aws:amz:$AWS_REGION:bedrock-mantle"

# Claude Platform on AWS
--aws-sigv4 "aws:amz:$AWS_REGION:aws-external-anthropic"
-H "anthropic-workspace-id: $ANTHROPIC_AWS_WORKSPACE_ID"
```